A retired teacher installs Claude's browser extension on his daughter's advice, opens it next to a library catalog, and stares at the empty message box. He has no idea what is reasonable to ask for on this page.

Claude in Chrome offers contextual suggestions for that moment. These are prompt suggestions and helpful tips based on the website being visited, and they give him a starting point with Claude. He clicks the Claude icon in the Chrome toolbar to open the side panel while on the site and looks at what is suggested there. The extension is available on the paid Pro, Max, Ultra, Team, and Enterprise plans in Google Chrome, and it isn't supported on other Chromium-based browsers or mobile devices.